Where will the saved notes appear on disk? A developer building a wedding-planning assistant asks this because she hoped to keep them in a folder of her own choosing, beside the app's other data, and to spell out that location in her prompt.

For a memory store attached to a self-hosted Claude Managed Agents session, the mount path is not a settable field. It is derived from the store's name and sits under `/mnt/memory/`: a store named "User Preferences" lands at `/mnt/memory/user-preferences/`. Cloud sessions use that same path, so the location stays put when tool execution moves between Anthropic's containers and her own. The session's system prompt already describes the path to the agent.

The SDK worker (`EnvironmentWorker` in Python, TypeScript or Go) does the download; the `ant` CLI worker doesn't mount stores. This is unavailable on Claude Platform on AWS and Claude Models on Google Cloud (Anthropic managed).